The portfolio-rebalance-review skill, part of Anthropic's Claude for Financial Advisors plugin, defines what counts as agreement to save a portfolio in the analytics platform during Step 2b (Portfolio Analytics). Agreement must come in the advisor's own words, in the current conversation. Five forms qualify: a yes to the save request, picking the option to save a new portfolio, accepting the comparison that Step 6 offers, agreement given the same way in /pre-meeting earlier in that conversation, or an unprompted statement such as "save whatever Advisor Center needs".